**Q: We stack our PRs, one branch on top of another. When the Claude review crew looks at the upper one, what does it compare against, and whose config does it use?**

A stacked pull request, meaning one that goes into a branch other than the default, is reviewed against that branch. The pull request review crew (`pr-review-crew` in anthropics/claude-quickstarts) therefore sees only that pull request's own change and leaves out the changes in the layer beneath it.

Configuration follows a different rule. The crew's `crew.toml`, its rules files and the protected paths still come from the default branch, never from the branch below. If the lower branch edits `crew.toml`, those edits are not what governs the review of the pull request stacked on it.